Each morning a lone security engineer at a mid-sized software firm faces a queue of scanner alerts longer than she can read, and many are not real problems. Semgrep's noise filtering feature targets that queue. According to Anthropic's case study, it analyzes security alerts to separate true issues from false positives, reducing alert volume by 20% out of the box and up to 40% over time. It is one of several Semgrep features powered by a variety of large language models, including Claude. Semgrep checks the feature against known answers. Staff Engineer Bence Nagy explained, "For our noise filtering feature, we've built evaluation suites containing thousands of pre-classified security findings to measure accuracy precisely."